**An instruction with a short lifespan**

Suppose an application wants Claude to do something now, such as give a brief status report, without that instruction governing the rest of the conversation. The Claude API handles this with an entry placed directly in `messages` whose effect ends at the next user message. Its `role` is `"system"`, its `content` is the instruction text, and its `clear_at` value is `"next_user_message"`. This kind of entry is called a turn-scoped system message. It is a beta capability, and requests that use it send the beta `mid-conversation-system-clear-at-2026-08-21`.

```python
{"role": "system", "content": REMINDER, "clear_at": "next_user_message"}
```

Here `REMINDER` is a Python string with the instruction.